Model support for streaming thinking summaries on the Claude API, where `display` is `"summarized"` and a summary of Claude's thinking streams ahead of the answer, covers twenty model IDs:

- Fable: `claude-fable-5-2`, `claude-fable-5-1`, `claude-fable-5`
- Mythos: `claude-mythos-5-2`, `claude-mythos-5-1`, `claude-mythos-5`, `claude-mythos-preview`
- Opus: `claude-opus-5-6`, `claude-opus-5-5`, `claude-opus-5`, `claude-opus-4-8`, `claude-opus-4-7`, `claude-opus-4-6`, `claude-opus-4-5-20251101`
- Sonnet: `claude-sonnet-5-6`, `claude-sonnet-5-5`, `claude-sonnet-5`, `claude-sonnet-4-6`
- Haiku: `claude-haiku-5-5`, `claude-haiku-4-5-20251001`

On Claude Opus 5.6 and Claude Sonnet 5.6, the summary arrives after the reasoning ends.